`Tool.InputSchema` is a type nested inside the `Tool` class of the Anthropic Java SDK, and the two together are the key types for strict tool use on the Claude API. Strict tool use is a non-beta feature. A request that uses it is sent with `client.messages()`, and its `MessageCreateParams` is the one from `com.anthropic.models.messages`, the package that matches that endpoint.